**Q: I came across atlassian-twg-cli in the Claude marketplace. What is it?**

That is the marketplace identifier for Atlassian Teamwork Graph CLI, a plugin from the Claude marketplace's plugin listings. Atlassian calls it its "agent-first interface to your entire work context," meaning the Jira issues, Confluence pages, Bitbucket PRs and connected third-party data sources that make up a person's work. The listing describes it as purpose-built for coding agents like Claude Code, whether you run Claude Code in the terminal or on the desktop. It is powered by Atlassian's context graph. A typical request from a coding session would be to draft a Jira issue from a pull request and link it to the epic.